The General Translation connector for Claude lists several tools that deal with files and jobs:

- `create_file_uploads`
- `create_asset_uploads`
- `get_file_content`
- `get_file_status`
- `get_job`

General Translation is an AI localization platform for software teams, and its connector lets Claude upload source files, queue translations, check their progress, and download or review translated files from a conversation.